**Worked example: an internal investigation with employment-legal**

Suppose an in-house employment lawyer needs to investigate a workplace complaint using the Employment Counsel Plugin (`employment-legal`) from Anthropic's anthropics/claude-for-legal repository. Five skills carry the matter from opening to reporting:

```
/employment-legal:investigation-open
/employment-legal:investigation-add
/employment-legal:investigation-query
/employment-legal:investigation-memo
/employment-legal:investigation-summary
```

She opens the new matter with `investigation-open`. As material arrives, `investigation-add` puts documents, interview notes or observations into the open investigation. When she wants to check what has been gathered, `investigation-query` lets her ask questions against the investigation log. `investigation-memo` drafts the privileged memo and can update it later. Finally, `investigation-summary` drafts a summary from that memo for a specific audience.

Behind these five skills sits a reference skill, `internal-investigation`, which carries the detailed frameworks and templates and is loaded as needed. International expansion follows the same pattern. `/employment-legal:expansion-kickoff [country]` begins planning for a new country, `/employment-legal:expansion-update [country]` updates a tracker already in progress, and the reference skill `international-expansion` holds the frameworks and templates for that work.

The memo she receives is a draft for attorney review. The README says no output is a legal conclusion: the plugin reads, applies the playbook, spots issues and drafts, and the lawyer reviews, verifies and decides. As she reviews, the source tags on citations show her which came from a research tool and which need checking. Privilege markers have been applied conservatively to prevent accidental waiver. Filing, sending or executing anything requires explicit confirmation.